Translating a trivia app means editing thousands of strings spread over JSON and YAML files. Its developer began writing custom helper functions so an agent could search, edit and compare them.

Those helpers duplicate what a Claude Managed Agents (beta) cloud sandbox provides in the shell. The agent can pull the repository with `git`, download a string pack with `curl` or `wget`, and open it with `tar` or `unzip` (`zip` is there for repacking). `rg` (ripgrep) finds keys quickly, `jq` and `yq` process JSON and YAML, and `sed`, `awk` and `grep` handle plain text streams. `diff` and `patch` cover file comparison. The terminal multiplexer `tmux` and the editors `vim` and `nano` are installed too.

The set is pre-installed in `cloud` environments only. A self-hosted sandbox offers whatever your worker provides.